**Why build my own benchmark when every new model ships with scores?**

*Surely the published numbers tell me whether a release is an upgrade for my lab work.*

Public scores say little about your particular work, and new models arrive often. For those reasons, the Claude Academy course AI Fluency for Scientists (beta) has you build a benchmark of your own, meaning a standard test for AI models based on the tasks you care about. It gives you a repeatable measurement, so when a model is released you can tell in minutes whether it does your work better. The course also asks you to settle ahead of time what you will do once a model does improve on those tasks.